Smart Ad Creator is a feature of the QuickDesign CLI (@quickdesign/cli) that builds ads from a product URL. It can produce a single concept ad, or, in its Advantage+ mode, fan out 16 concepts in parallel. Advantage+ runs through the `ad-creator advantage-plus` subcommand, and the output folder receives one .jpg for each concept that completes:

```bash
quickdesign ad-creator advantage-plus \
  --product-url https://kizik.com/products/bowen-black --wait -o ./ads
ls ./ads/   # one .jpg per completed concept
```